To test MCP (Model Context Protocol) prompts by hand in the Building with the Claude API course, a developer launches the course's example command-line client with `uv run main.py` and picks a prompt from a list of commands. That list opens on typing a forward slash. Getting the document `plan.md` rewritten in Markdown, for instance, takes one command that calls the server's "format" prompt:

```
/format plan.md
```